# Glossary: Skill Terms in Claude Managed Agents

These definitions apply to Claude Managed Agents, where agent creation uses the beta `managed-agents-2026-04-01`.

**Skill.** A reusable, filesystem-based resource that gives an agent domain expertise and loads on demand.

**Attached skill.** A skill that is part of the agent definition. It is listed in the `skills` array passed to `client.beta.agents.create()`.

**Repository skill.** A skill found in a GitHub repository that a session mounts with a `github_repository` resource. Its home is the session's resource, not the agent definition, and it works on cloud sandboxes only. Repository skills and attached skills can serve the same agent together.

**Skill reference.** One entry in the `skills` array, made of `type`, `skill_id` and an optional `version`.

**`type`.** Either `"anthropic"`, for a pre-built Anthropic skill, or `"custom"`, for a skill that your organization created through the Skills API.

**`skill_id`.** Its meaning follows `type`. An Anthropic skill is identified by name: `"xlsx"`, `"docx"`, `"pptx"` or `"pdf"`. A custom skill is identified by its Skills API ID, such as `"skill_abc123"`.

**`version`.** Either `"latest"` or a specific version number. Both kinds of skill accept it, and leaving it out means `"latest"`. The two references below select the same thing:

```json
{"type": "anthropic", "skill_id": "xlsx"}
```

```json
{"type": "anthropic", "skill_id": "xlsx", "version": "latest"}
```

**Discovered skill.** A repository skill that the scan at session start has found. For each one, the agent is shown three things: the name, the description and the path in the sandbox.

**`SKILL.md`.** The file that defines a skill. The agent reads a discovered skill's `SKILL.md`, along with any scripts or resources shipped with it, when a task matches that skill.